**I'm reading up on how Claude was positioned for large companies in mid-2024. Which enterprise capabilities were listed then?**

A reference answer in the evaluation set of the Claude Cookbook's Retrieval Augmented Generation guide, published July 2, 2024, named four:

1. A 200K token context window.
2. Tool use, for integrating Claude with specialized applications.
3. Multimodal input.
4. Enterprise-grade security and data handling for sensitive information.

The list describes older models. The guide's recorded evaluation ran on Claude 3 Haiku for generation and Claude 3.5 Sonnet for judging, so the 200K figure and the other items are a record of that period and not a specification of current Claude models. In that run, a generated answer covering all four points plus extra detail was marked correct.